Used to timers measured in milliseconds, the developer of a photo-captioning function enters `900000` to get fifteen-minute Claude API credentials. The request is refused.

The credentials come from Workload Identity Federation (WIF), where a workload trades a JWT from its identity provider for a short-lived Anthropic access token. The field in question, `token_lifetime_seconds`, counts seconds. It takes an integer between `60` and `86400`, which is 1 minute to 24 hours, and Anthropic rejects anything outside that range at request time. Fifteen minutes is written like this:

```json
"token_lifetime_seconds": 900
```

The default is `3600`, or one hour. The lower bound matters too: a value of `30` for a very brief function run is also out of range, and `60` is the shortest lifetime allowed.